A rise in performance from 3.3 to over 4.3 is what Anthropic's case study reports for SK Telecom's Telco LLM (large language model). The case study attributes the gain to end-to-end retrieval-augmented generation (RAG), achieved by joining the company's own in-house RAG model with Claude. "A killer combination" is the name that SK Telecom's Eric Davis gave the pairing.